**Removing `procedure_runner`**

`procedure_runner` is one of the selectable components in the SRE agent breakout of Anthropic's `agent-sdk-workshop`. A suggested experiment is to remove it and watch how the agent handles a runbook afterward. The question to answer is whether the agent still walks through the runbook's steps systematically or starts to skip around. One of the breakout's test prompts fits this check: "Is there a runbook for this? Walk me through it."